Lorikeet, a platform listed as a plugin in the Claude marketplace, says its AI agents are built on a unique architecture. By Lorikeet's account, that architecture focuses on two things: flexibility, and the ability to take actions that solve customers' problems in the most challenging circumstances. The company contrasts this with simply telling customers to self-serve.